**Q: So I can get a tiered social studies plan from Claude's differentiation skill without supplying exit ticket results first?**

Yes. In Anthropic's `k12-lesson-differentiation` skill, the social studies reference has Claude generate the default tiered plan and then ask: "Do you have any recent signals about where students are — a vocabulary check, a prior sourcing task, or exit ticket results?" The reference treats an answer as a useful refinement, not a required input. Its reasoning is that formative assessment data in social studies mainly helps confirm which of two default barriers, vocabulary or the sourcing routine, deserves more weight. Such data rarely changes the scaffold type entirely, according to the reference.